**My company moved us to a Claude Team plan. I assumed each of us would just switch on Skills in our personal settings, the way I did on Pro. Is that right?**

Not on a Team plan. On Team and Enterprise plans, an organization Owner controls both Claude Skills and the Code execution and file creation setting that Skills require. The Owner finds these in Organization settings > Plugins & skills, on the Policy tab.

What you remember from Pro is how the Free, Pro, Max and Ultra plans work: the user checks Code execution and file creation in Settings > Capabilities. If you want Skills on your company's plan, the person to ask is an Owner of your organization.